**Q: I'm new to Claude Managed Agents and keep seeing the phrase "self-hosted sandbox." What does it actually mean?**

The sandbox is the environment where a Claude Managed Agent executes its tools. A self-hosted sandbox, which Anthropic released in public beta on May 19, 2026, places that environment on infrastructure you control or with a managed sandbox provider such as Cloudflare, Daytona, Modal or Vercel. So "self-hosted" covers two arrangements: running it on your own infrastructure, or letting a provider handle the compute and isolation. According to Anthropic, code execution, sensitive files, packages, services and data then stay within your enterprise perimeter, under your security and runtime controls.